A newsletter-writing platform resells its Claude-powered editor to publishers and plans to pass along the option of reviewing safety findings themselves. Its developer assumes that the records of Anthropic staff views will work as they do in the company's internal organization.

That assumption needs checking. Enterprise Frontier Safeguards (EFS) lets an organization bring its own storage and do its own review, and it can be offered to customers. Access Transparency is the record of each covered view of data by someone at Anthropic. When you offer EFS to your customers, a different set of Access Transparency rules comes into play. This holds on Claude Platform, Claude Models on Google Cloud (Anthropic managed) and Claude Platform on AWS.

The different rules are confined to the organization that carries the customers' traffic. They don't apply to the company's separate internal organization.